**Q: Claude API agent working on one project for about two weeks. What should I try first for context management?**

Try the memory tool first. It lets the agent write structured notes to persistent external storage, so it can track progress across tasks and sessions without holding everything in the active context window. Work that spans days or weeks is the workload where memory is the suggested starting point, ahead of compaction (summarizing the conversation) or tool-result clearing (dropping old tool output).

Watch two costs. Reading and writing notes takes tool calls, which adds overhead. Saved notes can also go stale when the underlying facts change during those two weeks. Treat this recommendation as a hypothesis and test it on your own agent.